Mei's security firm scans Model Context Protocol (MCP) servers and gathers ratings and download numbers. She currently publishes them in a separate file and would rather ship them inside each server's record.

If her service is a subregistry, an aggregator that implements the OpenAPI spec of the MCP Registry (in preview), it can inject custom metadata through the `_meta` field of a server's `server.json`. The recommendation is to nest the data under a key that reflects the subregistry. This excerpt shows only the `_meta` part:

```json
"_meta": {
  "com.example.subregistry/custom": {
    "user_rating": 4.5,
    "download_count": 12345,
    "security_scan": {
      "last_scanned": "2025-10-23T12:00:00Z",
      "vulnerabilities_found": 0
    }
  }
}
```

Mei replaces `com.example.subregistry/custom` with a key naming her own subregistry. The block sits at the top level, beside fields like `name`, `version` and `packages`.